**`claudeCode.claudeProcessWrapper` as a fix for a missing bundled build**

`claudeCode.claudeProcessWrapper` can be set to a separately installed `claude` binary when the Claude Code VS Code extension finds no bundled Claude Code program built for your computer. It is an alternative to the two usual repairs, which are reinstalling the extension and installing the extension package made for the build your computer needs. The option is open whether or not the error message says which build the extension holds.